A product manager at a travel startup spends much of her day in Claude and keeps leaving it to look up how rival booking sites and their phone apps are doing. She wonders whether that kind of data can come to her inside Claude instead.

Similarweb has a plugin for this. It is listed in the Claude marketplace on claude.com, at https://claude.com/marketplace/plugins/similarweb, and the listing sums it up in one line: "Real time web, mobile app, and market data." That description covers both things she checks, websites and mobile apps, along with data about the wider market. To get it, she opens the Similarweb listing and selects "Add to Claude", which opens in a new tab.